**We keep adding Plugins to one of our company's marketplaces, and I'd hate to configure installation for each new one by hand. Does the Claude API let me set something once for the whole marketplace?**

It does, through the Update Plugin Marketplace endpoint in the Claude API's beta organization group:

```
POST /v1/organizations/plugin_marketplaces/{marketplace_id}
```

This call sets the default installation setting of one of the organization's own plugin marketplaces. Every Plugin in that marketplace without a setting of its own gets the default as its organization-wide setting, and that includes Plugins added later.

Two conditions apply. The default reaches only Plugins that lack their own setting, and the endpoint is for marketplaces that belong to the organization itself.